A two-field response containing an `id` and the type `rbac_group_deleted` confirms that a Claude Enterprise group is gone:

```json
{
  "id": "rbac_group_01UvWxYzAbCdEfGhIjKlMn",
  "type": "rbac_group_deleted"
}
```

Identity-provider-managed (`scim`) groups never produce it, because deleting one through the Admin API fails with 400. The request that yields this result is `DELETE /v1/organizations/rbac_groups/{rbac_group_id}`, authorized by the `write:rbac_groups` scope. Its Python SDK form is `client.beta.organization.rbac_groups.delete("rbac_group_01UvWxYzAbCdEfGhIjKlMn")`.